A hospital facilities manager has only ever asked AI for short emails. He has a messy planning job that could take days and assumes it is out of reach. Anthropic's July 16, 2026 advice is to bring Claude Fable 5 harder work than he is used to giving AI, even work that is messy, unclear or would take hours or days. In Claude Cowork, he picks an outcome he is responsible for, says how he would judge it, and lets Claude propose the steps.

Anthropic also advises starting with work he knows how to verify, such as the first draft of next quarter's plan for his team. Because he knows the priorities well, he can quickly tell whether Claude's pass holds up. He then delegates bigger jobs as the results prove reliable.